An IT team may want to replace an LLM gateway's token or URL, or swap the API key for the same Microsoft Foundry resource, without asking users of the Claude add-ins for Microsoft Office to log out. A URL change made this way erases no data by itself, but it hides existing conversations from chat history in all the apps, including Outlook, until the earlier URL is restored. Hidden conversations continue to count toward each app's limit of 50. The mechanism that makes these changes with no log-out is a bootstrap endpoint, which supplies settings per user.